**Can staff browse the web in the Claude Code desktop app while Claude stays off those pages?**

*I'd like our people to keep opening external sites in the Browser pane. I just don't want Claude reading or acting on them. Is `disableBrowserExternalNavigation` the right key?*

It's the wrong one for this goal, because `disableBrowserExternalNavigation` blocks external browsing for people and Claude together. Use `browserExternalPageTools` in its place. People can then go on visiting external sites, and Claude's tools can't read or act on those pages:

```json
{
  "browserExternalPageTools": "disabled"
}
```

Put that in `managed-settings.json`. Local dev server previews in the Code tab still work with Claude's tools, but in Cowork and chat Claude loses its tools on built-in browser pages, localhost included. Both keys are managed-only and read by the desktop app; the terminal CLI ignores them.